**Briefing for budget owners: what to re-estimate before adopting Claude Sonnet 5.6**

An engineering manager who approves a Messages API migration to Claude Sonnet 5.6 should ask for new numbers in four areas.

*Token volume.* Workloads leaving Claude Sonnet 4.6, Claude Sonnet 4.5, Claude Sonnet 4, or Claude Haiku 4.5 need a budget for more text tokens and more image tokens. Compared with those three Sonnet models, Claude Sonnet 5.6 has a lower price per token, but the same text produces about 30 percent more tokens. Allow engineering time to update code that rescales image coordinates. Whatever the starting model, ask for a token usage comparison on a few whole requests.

*Capacity and endpoints.* For the same four models, an organization with a Priority Tier commitment plans capacity without Priority Tier. Code that reaches the model through Claude Models on Google Cloud (Google managed) needs its regional endpoints replaced.

*Batch jobs and advisors.* Migrations from Claude Sonnet 5.5, Claude Sonnet 5, Claude Sonnet 4.6, and Claude Haiku 5.5 cap batch requests at 128,000 output tokens. Those four and Claude Haiku 4.5 also replace any advisor that Claude Sonnet 5.6 rejects, and they should expect encrypted advice.

*Effort, prompts, and refusals.* Effort is the level set in `output_config.effort`, and it defaults to `medium` on Claude Sonnet 5.6. The team tests several levels, picks one, and measures the cost. It should try `max` last, because that level can use many more tokens without a better result. Every migration also includes a prompt review, handling for refusals in every category, and a fallback configuration for retrying refused requests on another model.